**How to place Crunched in a model review**

Crunched, an AI Excel analyst built on Claude, can review a financial model before a senior colleague sees it. These steps follow the uses described in Anthropic's case study of the company.

1. **Run the error check first.** Crunched analyzes Excel models of any size for linking mistakes, logical flaws and methodology errors specific to finance. Customers use it as a review layer between analysts and VPs (vice presidents), with Crunched handling the first pass.

2. **Look at the finance-specific findings.** Crunched has proprietary logic and a dedicated detection system built on top of Claude. That system targets problems such as faulty net working capital estimation logic, add-backs missing from cashflow calculations and revenue assumptions mislinked across tabs. Generalist Excel AI tools wouldn't catch these, according to the case study.

3. **Test the assumptions.** A consultant reviewing a business model can have Crunched scan all assumptions and rate them optimistic, realistic or pessimistic. The assessment comes with rationales and verifiable links to sources. Crunched can gather data from PDFs, images, web sources, third-party financial data providers and customer-specific databases.

4. **Send the model to the VP.** The case study says the first-pass check saves iteration cycles, reduces embarrassing moments for analysts and gives VPs higher confidence in the work they receive. At one investment banking team, first-pass reviews that typically required VP oversight took minutes.